Access Transparency treats platform deployments differently from other customers. A platform deployment is one that serves Claude to its own end users, and for such a deployment the feature is not available on request. Attaching a customer-managed key can turn it on. The platform's operator should contact its Anthropic account representative to discuss the use case. The feature itself records human views of covered content by Anthropic personnel in the Compliance API Activity Feed.